**Q: I believe the LinkedIn Ads Optimizer can design tests on more than ad creative, such as forms or bidding. True?**

True. In the LinkedIn Ads Optimizer – Automations.app plugin on the Claude marketplace, the `linkedin-ads-experiments` skill designs LinkedIn Ads tests for audience, offer, creative, Lead Gen Forms, bidding or measurement. Creative is one of six listed test subjects. Automations.app's description adds that the tests are designed "with qualified-pipeline guardrails," so qualified pipeline is a constraint in the test design. The skill's listed job is design: the plugin's 12 skills are described as read-only, and the plugin makes no account writes, uploads or spend.